**Sendable events on Bedrock, outgoing and as returned**

Events that a client can send to a Managed Agents session on Amazon Bedrock are described twice in the beta API, each time as a six-variant union that includes user message, user interrupt and user tool confirmation. The parameters a client sends belong to `BetaManagedAgentsBedrockEventParams`. The form in which the server returns those events is `BetaManagedAgentsBedrockInputEvent`:

```
BetaManagedAgentsBedrockInputEvent =
  BetaManagedAgentsBedrockUserMessageEvent
  or BetaManagedAgentsBedrockUserInterruptEvent
  or BetaManagedAgentsBedrockUserToolConfirmationEvent
  or 3 more
```